Every month a finance analyst at a consultancy works out in a spreadsheet roughly what the staff's use of Claude Desktop on 3P (third-party) costs. She asks IT whether the app can show people a dollar figure itself.

It can, through the managed-configuration key `inferenceModelPricingEnabled` ("Show estimated cost"), a boolean available since version 1.37937.0. It shows an estimated cost in USD on the Usage page, at Anthropic list price unless a multiplier or per-model rates are set.

```json
{"inferenceModelPricingEnabled": true}
```

Two keys adjust the estimate: `inferenceModelPricingMultiplier` scales it, and `inferenceModelPricing` supplies per-model rates. Both are ignored while `inferenceModelPricingEnabled` is off. Model IDs that cannot be matched to a Claude model are left out until `inferenceModelPricing` gives them a rate, and a `modelPricing` in Claude Code's managed settings takes priority over all three keys.